**Policies, bucket, key, roles: done. Now what?**

*AWS side finished for EFS storage. Can I point a workspace at the bucket straight away?*

One step remains first. In the Claude Console setup of customer-owned storage on Amazon S3, the fourth and final step is connecting the bucket and testing the setup. Both the setup file and the test come from the **Connect storage** dialog. When the test passes, the bucket can be used in a workspace, where it holds that workspace's Sealed Safety Data.

Enterprise Frontier Safeguards (EFS) is in beta. Also note that selecting the bucket for a workspace and saving, or creating a workspace with it, counts as first use, which ties the bucket to your Anthropic organization in a way you should treat as permanent.